**Decision guide: where does this belong in a Claude Code setup?**

Teams configuring Claude Code for a large codebase must decide which mechanism should carry each piece of knowledge or each rule. These questions draw on the guidance Anthropic published on May 14, 2026.

**Does it apply broadly, whatever the task?** Use a CLAUDE.md file, a context file that Claude reads automatically at the start of every session. The root file holds the big picture, and files in subdirectories hold local conventions. Because this material loads each time, Anthropic advises keeping it focused so that it doesn't drag on performance.

**Is it an automated check, such as linting or formatting?** Use a hook, a script triggered by an event. Hooks enforce such rules deterministically, and Anthropic says they give more consistent results than counting on Claude to remember an instruction.

**Is it expertise that only some tasks need?** Use a skill. Skills rely on progressive disclosure: specialized workflows and domain knowledge stay out of the context until a task calls for them, so they aren't competing for space in every session. Anthropic gives two examples. A security review skill loads when Claude assesses code for vulnerabilities, and a document processing skill loads when a code change means documentation has to be updated.

**Does it matter in only one part of the repository?** Scope the skill to specific paths. A team that owns a payments service can bind its deployment skill to that directory, and the skill then never auto-loads for someone working elsewhere in the monorepo.

**Does it live in a system Claude can't otherwise reach?** Use an MCP server, the means by which Claude connects to internal tools, data sources and APIs. Some teams connect internal documentation, ticketing systems or analytics platforms. The most sophisticated, by Anthropic's account, built servers exposing structured search as a directly callable tool.